**What carries over from the old Claude Security to the new one, and what gets left behind?**

Findings carry over, and each one keeps its status. Scan history and schedules do not. According to the Claude changelog entry of November 23, 2026, which announced the retirement of the earlier version of Claude Security, a project that moved to the latest version has its findings copied with their status, while its record of past scans and its scan schedules are not copied. The earlier version can no longer be opened, so you cannot go back to it to view that history.